An on-call engineer at a ticket-resale marketplace sees a burst of failures during a busy evening. They come from code that resends refused requests to another Claude model with the refusal's token:

```text
fallback_credit_token: redemption temporarily unavailable
```

Her first thought is to strip the token, as for a malformed request. This one differs. It arrives as a 529 `overloaded_error`, whereas the other token errors of fallback credit are 400 `invalid_request_error` responses. Fallback credit is the beta feature (header `fallback-credit-2026-07-01`) that saves paying to cache the conversation twice on such a retry. The 529 says only that the token can't be checked right now. The same request with the same token should be sent again while the token's 5 minutes last. The SDK already retries this status; code that makes raw HTTP calls has to resend by itself.